**The query embedding in RAG**

The query embedding is the list of numbers that represents a user's question in a retrieval-augmented generation (RAG) pipeline. Claude Academy's "Building with the Claude API" course produces it by running the question through the same embedding model that converted the document's text chunks. The pipeline then sends the query embedding to the vector database, where the chunk embeddings are stored, and asks for the most similar ones. These are steps 4 and 5 of six, just ahead of building the prompt for Claude.